The founder of a small scheduling app has been told by a large client that the product should "handle the whole onboarding of new staff." The request is loose and far too big for one release, and he wonders whether any of Claude's product tools fits it.

Anthropic's product-management plugin includes the write-spec skill, whose description lists four situations it is meant for: turning a vague idea or user request into a structured document, scoping a feature with goals and non-goals, defining success metrics and acceptance criteria, and breaking a big ask into a phased spec. The client's request touches at least the first and the last of these. He can run `/write-spec` with the request as its argument, and the skill writes a feature spec or product requirements document (PRD) from it.